**Does a partial summary still pass the thinking check?**

A chat app on Claude Haiku 5.5, a model with preserved thinking, might discard its first thirty turns, summarize the latest ten, and send only that summary with the user's new message. No verbatim content older than the summary goes back to the Claude API, so there is no thinking block whose signature could mismatch the edited conversation. That makes the scheme a form of simple compaction, the recommended client-side shape. If the app replayed any turn older than the summary word for word, it would no longer qualify.